The encryption key for customer-owned storage in Enterprise Frontier Safeguards (EFS, beta) encrypts the bucket that receives workspace data. Creating the key is the customer's task, and so is creating the bucket. Both resources are made in the customer's own cloud account. The choice of provider does not change this: it is true for an Amazon S3 bucket and for a Google Cloud Storage bucket alike.